**What do I have to tell Terraform about a Google Cloud Storage bucket if I want Anthropic to write inference data to it?**

In the Anthropic Terraform provider, which is in public beta, the `anthropic_beta_external_storage` resource represents a storage bucket in your organization's own cloud account. A Google Cloud Storage bucket is described in its `provider_config.gcp` block, which has three optional string attributes: `bucket_name`, `project_number` and `region`.

```terraform
resource "anthropic_beta_external_storage" "example_beta_external_storage" {
  provider_config = {
    gcp = {
      bucket_name    = "acme-safety-retention"
      project_number = "<project_number>"
      region         = "us-east5"
    }
  }
}
```

`provider_config` cannot be updated in place, so changing it destroys and re-creates the resource. Access to a Google Cloud Storage bucket takes 10 minutes to work after it is granted, and a create activates the storage and checks the bucket, so grant access first.